`kubectl scale` with `--replicas=0` opens the shutdown of a departing Helm install of a Claude Enterprise MCP tunnel. A wait for pod deletion comes next, and the uninstall is chained to it with `&&`. Use the install's own cluster context and name.

```bash
kubectl -n mcp-tunnel scale deployment/mcp-tunnel --replicas=0
kubectl -n mcp-tunnel wait --for=delete pod --timeout=330s \
  -l app.kubernetes.io/instance=mcp-tunnel,app.kubernetes.io/component=gateway &&
  helm uninstall mcp-tunnel -n mcp-tunnel
```

After a timeout, look for a stuck pod with `kubectl -n mcp-tunnel get pods` before you run the commands again.